**After moving to a different Claude model, where should my new effort sweep start: at the level we ran before?**

Start from the new model's own default effort. Two things can differ after a Claude API model migration. Default effort varies from model to model, and the token allocation behind each level can change, so an identical `output_config.effort` value may not buy the same amount of work on the new model.

The level you tuned earlier was a result for the old model and shouldn't be carried over. Look up the new model's default, confirm which levels it accepts with the `thinking` setting your code sends, and run a fresh sweep with your saved sample requests and outcome check.